A property manager has to return a form to an office that only accepts documents by fax. Her own office has no fax machine, and she already does much of her desk work in Claude. She wonders whether she can handle the fax there too.

Fax.Plus covers this case. It is a plugin listed in the Claude marketplace, and its listing says it brings secure, cloud-based fax to Claude, so that users can send and receive faxes from Claude. Because the service is cloud-based, it works without a fax machine.

To set it up, she opens the listing at https://claude.com/marketplace/plugins/fax-plus and selects "Add to Claude", which opens in a new tab. The listing's one-line summary of the plugin is "Send and receive faxes securely from Claude".